A developer maintains an invoice-reconciliation agent for a bookkeeping app. A newer version of its Claude model has come out, and she wants to know whether switching is safe and worthwhile before she touches production.

On Claude Platform, a model upgrade is tested in five steps:

1. Check whether the new model has data retention requirements. Some models, such as Claude Fable 5.2, do.
2. Work through the new model's migration guide.
3. Audit the existing prompts against the new model.
4. Sweep effort, which means trying several values of the `effort` parameter. That parameter governs how much thinking, tool calling, and self-verification the model does.
5. Compare the new model's score and cost per completed task with the current model's.

She runs the final comparison on her own reconciliation tasks, because a newer model can raise or lower cost per task. Counting cost per completed task includes the failed attempts, which are billed too.